Kyle Coleman, Chief Marketing Officer at the go-to-market AI platform Copy.ai, said in Anthropic's case study: "In the content creation field, quality and creativity are critical." Marketers, he said, need to have confidence in the outputs being generated. He credited Claude with helping Copy.ai deliver "more human-like, creative content." Copy.ai was using the Claude 3 model family when he made these comments.